**`mcp_tools_enabled` values when `organization_id` is set (Compliance API)**

The `mcp_tools_enabled` update, which reports a change to a user's MCP tools setting inside a `claude_user_settings_updated` activity, is not guaranteed to be complete even when the activity has an `organization_id`. In the Claude Compliance API feed (`GET /v1/compliance/activities`), its `previous_value` and `current_value` may then list only the tools that changed, or they may be null or absent. The reason is scope: this setting covers all of the user's organizations, so some changes are recorded without their values.